It is Tuesday, and a developer's accounting-digest agent is scheduled for Monday morning. He does not want to wait six days to learn whether it works, and he is tempted to change the schedule temporarily.

Claude Managed Agents, Anthropic's hosted agent service, lets him fire a deployment (a scheduled agent job) by hand:

```
POST /v1/deployments/{id}/run
```

The manual run doubles as the smoke test. To see what it produced, he writes a small fetch helper. It reads the latest `deployment_runs` entry and takes its `session_id`, which identifies that run's session. The ID completes the Console URL, `https://platform.claude.com/workspaces/default/agents/sessions/{session_id}`, where `default` is swapped for his workspace slug. In the Python SDK, `files.list(scope_id=session_id)` lists the artifacts.

Deployments are newer than the rest of Managed Agents, so he checks that his SDK exposes `client.beta.deployment_runs`.